`mcp.private_hostnames` and `mcp.allowed_hostnames` treat ports in opposite ways in self-hosted Claude Managed Agents. In `mcp.allowed_hostnames`, an entry without a port allows every port, so name each port in use, as in `mcp.example.com:443`. In `mcp.private_hostnames`, leave the port out. When setting up workload authorization grants (beta, per-agent OAuth tokens), list a new private host in `mcp.private_hostnames` too if you control its DNS records.